A law librarian has been handed a subpoena memo with many citations and only an afternoon to check them. She needs a way to decide the order.

Memos written with the subpoena-triage skill, from the litigation-legal plugin in Anthropic's claude-for-legal repository, attach a source tag to each citation to show where it came from. Two examples from the template:

```
[Westlaw]
[web search — verify]
```

According to the template, tags containing `verify` carry higher fabrication risk and should be checked first. She should therefore start with the cites marked like the second example and move on to the rest afterward. A `[Westlaw]` tag changes the priority but does not remove the cite from her list, since the template treats every citation in the triage as AI-generated and unverified until it has been run through a legal research tool.